Suppose an engineering group would rather have its workspace's data land in an Amazon S3 or Google Cloud Storage bucket under its own cloud account than in storage that Anthropic manages. The feature it is looking for is called customer-owned storage, and it belongs to Enterprise Frontier Safeguards (EFS). The group should note the beta status of EFS. Availability rests on its agreement with Anthropic, which may include the Internal use only terms, the Commercial Terms of Service, and the Service Specific Terms.